Two scopes, `chat_message:write` and `chat_channel:read`, are the ones a Zoom chat integration typically requests; they are given as the typical set rather than a fixed requirement. They belong on an app whose type is General App (OAuth) and whose redirect URL points to the app's callback URL. This checklist for using the Zoom Team Chat API comes from the "What You Need" list in the Zoom plugin's Team Chat OAuth setup example, part of the anthropics/knowledge-work-plugins GitHub repository.